**Q: If loads of agents are translating code in parallel, won't they all drift and handle tricky cases differently?**

Anthropic's migration process, described in its July 16, 2026 guide to code migrations with Claude Code, is built to prevent that; the guide says drift "has nowhere to hide." Two mechanisms do the work. First, reviewers cite the rule behind every finding, so a violation of the migration rules becomes an item in the fix queue instead of a quiet divergence. Second, when an agent runs into an edge case, the fix becomes a rule that every subsequent agent follows.